For a real estate analytics dashboard, a solo developer wants Claude to find articles, read pages and crunch numbers. He has started sketching a scraper and a place to execute generated code, and the list keeps growing.

Server tools on Claude Platform remove much of that work. These tools run on Anthropic's infrastructure, and examples include `web_search`, `web_fetch`, `code_execution` and `tool_search`. The developer sees their results directly and writes no execution handling for them.

One exception matters if he also defines a client tool, meaning a tool his own application runs, such as a listings lookup. Claude can call several tools at once as a group of parallel tool calls. When a server tool is called in the same group as one of his client tools, he cannot count on seeing the server tool's results directly in the usual way.